**List Session Threads with curl on the Claude API**

List Session Threads, a beta Managed Agents endpoint, returns the threads of one session. On the Claude API it is called at `api.anthropic.com`, with the session ID in the path, a version header, a beta header and the API key sent as a bearer token in `Authorization`.

```bash
curl https://api.anthropic.com/v1/sessions/$SESSION_ID/threads \
    -H 'anthropic-version: 2026-10-21' \
    -H 'anthropic-beta: managed-agents-2026-04-01' \
    -H "Authorization: Bearer $ANTHROPIC_API_KEY"
```